# Threat Model: What Each Check in an Inference Hooks Verifier Stops

An AI security server for Inference hooks (Claude Enterprise only) sits at a public HTTPS URL, so it has to tell Anthropic's signed requests from everything else. The snippets are Python, using only `base64`, `hashlib`, `hmac` and `time`; a standard library with HMAC needs no added package, though the Standard Webhooks project offers libraries for most languages.

**A captured request sent again later.** `webhook-timestamp` holds the signing time in Unix seconds as a decimal string. Refuse values over 5 minutes away in either direction, and refuse non-integers:

```python
try:
    signed_at = int(timestamp)
except ValueError:
    return False
if abs(time.time() - signed_at) > 300:
    return False
```

**A forgery made possible by bad configuration.** An empty key lets anyone sign. An undecodable secret should reject the request instead of crashing the process:

```python
try:
    key = base64.b64decode(secret.removeprefix("whsec_"), validate=True)
except ValueError:
    return False
if not key:
    return False
```

**A junk signature header.** `hmac.compare_digest` compares in constant time, but raises on non-ASCII `str` input. Compare bytes, with `message_id` from `webhook-id` and `signatures` from `webhook-signature`:

```python
expected = b"v1," + base64.b64encode(
    hmac.new(key, f"{message_id}.{timestamp}.".encode() + body,
             hashlib.sha256).digest()
)
return any(hmac.compare_digest(expected, s.encode())
           for s in signatures.split())
```

**Self-inflicted lockout.** Most verification bugs come from two slips that turn away real traffic. One is letting `body` be JSON that was parsed or re-encoded instead of the bytes received. The other is a URL-safe decoder: secret and signature use standard base64, so a secret containing `+` or `/`, as most do, decodes to the wrong key.